**Two GitHub secrets, two locations (Managed Agents, Ruby SDK)**

An agent that calls GitHub's MCP server and also works in a mounted repository deals with two credentials in Claude Managed Agents. The one for the MCP server lives in a vault (credential storage), which the session picks up through `vault_ids: [vault.id]`. The one for the mount is written directly on the repository resource as `authorization_token`. A single Ruby session-creation call supplies both, as the comments below mark.

```ruby
client.beta.sessions.create(
  agent: agent.id,
  environment_id: environment.id,
  async_tools: {type: "enabled"},
  vault_ids: [vault.id], # GitHub MCP credential is in this vault
  resources: [{
    type: "github_repository",
    url: "https://github.com/org/repo",
    mount_path: "/workspace/repo",
    authorization_token: "ghp_your_github_token" # token for the mount
  }]
)
```